Less coordination between people and clearer individual ownership are why small teams sped up AI-assisted development at DoorDash, according to its co-founder. When one person holds a single thing or a couple of domains, teammates overlap less and need fewer check-ins to stay out of each other's way. Andy Fang offered this lesson in an Office Hours interview with Anthropic's Boris Cherny about what accelerated development as DoorDash adopted Claude Code.